**Some of my sub-tasks need a reviewer and others need someone to write tests. On Claude Managed Agents, is that one big agent with every tool, or several?**

Several. In a multiagent session (Claude Managed Agents, beta), sub-tasks that call for different skills each get a dedicated agent with its own model, a narrow `system` prompt and only the tools it needs. You create each one with the ordinary agent call, then list its ID in the `multiagent` config of the lead, the agent that delegates. In the Python SDK:

```python
reviewer = client.beta.agents.create(
    name="Concurrency reviewer",
    description="Read-only reviewer for race conditions and deadlocks.",
    model="claude-sonnet-5-6",
    system="Review only the files you are pointed at.",
    tools=[{"type": "agent_toolset_20260401",
            "default_config": {"enabled": False, "permission_policy": {"type": "auto"}},
            "configs": [{"name": n, "enabled": True} for n in ("read", "glob", "grep")]}],
)
```

The lead then puts `reviewer.id` in `subagents.predefined_agents`. Names must be unique across that roster, and no agent should be named `self`.